Teams on Claude Platform or Claude Enterprise are not limited to one cloud when they pick a home for the key that Anthropic will use on certain stored data. A key kept in Amazon's AWS KMS works for either product, and so does one kept in Azure Key Vault. Google Cloud KMS is the remaining choice. Supplying a key from one of these services is what Anthropic calls customer-managed encryption keys, or CMEK.